An existing Premium Access subscription or Editorial Subscription permission is the prerequisite for searching and licensing Getty Images content from a Claude conversation. Someone who is unsure about that requirement is directed to their own Getty Images representative. Both points come from the Claude marketplace listing for the Getty Images MCP server, the integration that brings those search and licensing tools into Claude.